Before the Scorecards and Desk tabs are used, a one-time step called "Setup → Provision the desk" is completed in the web console at http://localhost:3100. Getting that console running takes `npm install`, then `cp .env.example .env.local` with `ANTHROPIC_API_KEY` and `EDGAR_IDENTITY` set in the new file, then `npm run dev`. The prerequisites are an Anthropic API key that has Managed Agents access and Node.js 22+. These steps form the quickstart for The Research Desk, the SEC agents workshop in anthropics/cwc-workshops.